**Q: Am I right that pulling the list of Zoom Events registrants and pulling the list of session attendees take two different permissions?**

Yes. The granular OAuth scopes reference in the partner-built Zoom plugin, part of Anthropic's knowledge-work-plugins repository, puts exactly two endpoints in the Zoom Events Registrants group and gives each a scope of its own. "List registrants" uses `zoom_events:read:list_registrants`, and "List session attendees" uses `zoom_events:read:list_session_attendees`. Both are read scopes, and both also come in a form ending in `:admin`: `zoom_events:read:list_registrants:admin` and `zoom_events:read:list_session_attendees:admin`.